Three sticky notes sit on the wall of a team that makes a houseplant-care tracker: "account creation from our connector," "login on our site," and "open to everybody." All three involve people using their Claude account, and nobody has put them in sequence.

They map to the path for Signing in with Claude, a feature powered by Claude Platform OAuth. The team first sets up its OAuth app, the product's registration with Anthropic, for sign-in. With that done, it can let people sign up from its connector or sign in from the tracker itself. The third note takes a separate step: to open the app to any Claude user, the team publishes it for review.

Claude Platform OAuth is a beta service, so endpoints, parameters, and behavior can change, and it might not be suitable for production use.